# Prompt Engineering as a Measured Cycle

Prompt engineering begins with a prompt that already exists. Its purpose is to improve that prompt so that it produces more reliable, higher-quality outputs. Claude Academy's course "Claude with Amazon Bedrock" treats this as a procedure: you write an initial prompt, evaluate how it performs, and then apply engineering techniques systematically, one step after another.

Two activities are involved. Prompt evaluation is the automated testing of prompts. It leads into prompt engineering practices, such as structuring a prompt with XML tags. Evaluation shows how a prompt currently performs, and engineering changes the prompt in response.

The course arranges the work in five steps:

1. Set a goal.
2. Write an initial prompt.
3. Evaluate the prompt.
4. Apply a prompt engineering technique.
5. Re-evaluate to verify that performance is better.

Steps four and five repeat for as long as the prompt is being refined. Every technique is followed by another evaluation, so an improvement is confirmed by a result and is not simply assumed.

One practical example runs through this part of the course. The goal is a prompt that generates one-day meal plans for athletes, based on four pieces of information: height, weight, physical goals and dietary restrictions. Learners test that prompt with the improved evaluation pipeline in the notebook `001_prompting.ipynb`, which builds on the pipeline from earlier modules of the course.